A solo general counsel pastes a clause into a spreadsheet cell, and instead of the text she sees a formula error. The clause begins "- The parties agree..." and she doesn't see why that should break anything.

The leading hyphen is the cause, because Google Sheets tries to parse it as the start of a formula. The Google Sheets spec of the tabular-review skill, in the corporate-legal plugin of Anthropic's claude-for-legal repository, calls this a real failure mode. It requires that any verbatim quote beginning with `=`, `+`, `-` or `@` be prefixed with a single quote (`'`) so that Sheets doesn't treat it as a formula. Escaped, her clause is written as:

```
'- The parties agree...
```

Without the escape, a clause like this renders as a formula error in the review grid.